**One shared options struct for all agent calls?**

*Ten years of Go here. I planned a helper that builds a single params value and hands it to update, list, archive and send. Does the Claude Managed Agents surface of Anthropic's Go SDK allow that?*

A single type won't fit, because each call takes its own params struct as the last argument. All four methods sit under `client.Beta`:

- `Agents.Update` takes `anthropic.BetaAgentUpdateParams`.
- `Agents.Versions.ListAutoPaging` takes `anthropic.BetaAgentVersionListParams`.
- `Agents.Archive` takes `anthropic.BetaAgentArchiveParams`.
- `Sessions.Events.Send` takes `anthropic.BetaSessionEventSendParams`.

Listing versions and archiving can be called with an empty literal, as in `anthropic.BetaAgentArchiveParams{}`. The update struct holds fields such as `Version` and `System`, and the send struct holds the `Events` slice.